`zoom-meeting-sdk-electron`, a skill of the partner-built Zoom plugin in Anthropic's knowledge-work-plugins repository, carries a warning about feature availability in the Zoom Meeting SDK for Electron. Its wording is: "Feature support differs by platform/version; check module docs before implementation." A developer following the skill therefore reads the documentation of the relevant module first and writes the implementation afterward.